**I reran Terraform for our Claude storage bucket and got "Instance cannot be destroyed." A teammate saw "organization_id differs from the value that Terraform's state keeps". Should I just remove `prevent_destroy`?**

Leave `prevent_destroy` in the file. Both messages have the same fix when you set up customer-owned storage for Enterprise Frontier Safeguards (beta) on Google Cloud Storage: pass the values from your first apply. Find the original `terraform apply` command and reuse its `-var` values, which are `project_id`, `project_number`, `organization_id`, `bucket_name`, and `region`.

There is one exception. If the `organization_id` in that first apply was itself wrong, don't try to correct it yourself. Change nothing and contact your Anthropic account team.